Narrowing a cost or usage report to both chat and Claude Code means naming two products in a single Claude Enterprise Analytics API call. Each product gets its own copy of the parameter, joined with an ampersand:

```
products[]=chat&products[]=claude_code
```

This repeat-per-value form is called bracket notation, and the API's list parameters use it. Whatever the query contains, the request also has to carry the versioning header, `anthropic-version`, which is expected on each call and not only on the first.